# Annotated listing: one beta request in the Anthropic Python SDK, line by line

The listing below sends a single message to `claude-opus-5-6` with the context editing beta enabled, prints any undocumented fields in the response, and closes the HTTP client at a known point.

```python
from anthropic import Anthropic

with Anthropic() as client:                               # A
    response = client.beta.messages.create(               # B
        model="claude-opus-5-6",
        max_tokens=1024,
        messages=[{"role": "user", "content": "Hello, Claude"}],
        betas=["context-management-2025-06-27"],          # C
    )
    print(response.model_extra)                           # D
```

**Line A** uses the client as a context manager, so the HTTP client closes automatically when the block exits. Without the `with` statement, the SDK closes the underlying connections when Python garbage collects the client. Calling `.close()` on the client is the manual alternative.

**Line B** goes through `client.beta`, the property that gives access to most beta features of the Claude API.

**Line C** enables the particular feature. The `betas` field holds beta headers, which are strings that each turn on a beta feature. The header for context editing is `context-management-2025-06-27`. A different beta feature needs its own header in this field.

**Line D** looks beyond the documented fields. The response is a Pydantic model, and properties that are undocumented are kept on it as extra fields. `response.model_extra` returns all of them as a dict. A single one can be read with attribute access, in the style of `response.unknown_prop`, where `unknown_prop` stands for the property's name.